CLAUDE.md in anthropic-sdk-ruby, the Ruby SDK for the Claude API, asks contributors to fix things upstream wherever they can before writing custom code. Three kinds of problem belong in the OpenAPI spec: a missing parameter, an out-of-date doc string, and a response the models can't represent, such as a missing required field, an unknown enum member or a nullability mismatch. Broken generated infrastructure in `lib/anthropic/internal/**` (transport, retries, SSE and multipart handling, coercion) belongs in the generator, and fixing it there is preferred over a local patch.